Halfway through a long test run, your application may want to tell Claude how far the job has come. The first result for that call already went out with `status: "running"`, so you send another `tool_result` block for the same call and mark it `status: "running"` again. The call stays open, whereas a block without that status would end it. Async tools on the Messages API (select models, for example Claude Sonnet 5.5) call this kind of late result a progress update.